**Finance, sales and engineering each name their Agent Skills in their own style. Fine to let every team decide?**

Better not. The enterprise recommendation for Agent Skills is a naming convention that stays consistent across the whole organization, so agree on one and have all teams follow it. Anthropic's Skill authoring best practices include a part on naming conventions with formatting guidance, and that is the place to start.

As an illustration of consistency, `formatting-sales-reports`, `querying-pipeline-data` and `updating-crm-records` all share one pattern. Names deserve the attention because a Skill's name and description form the metadata that sits in the system prompt and that Claude uses when selecting a Skill.